**Decision guide: which Agentforce ADLC skill fits the request?**

Agentforce ADLC is a plugin in the Claude marketplace on claude.com for developing Agentforce agents. This guide matches four common starting points to the skill whose description covers them.

**You have a session id and a question about that session.** Choose agentforce-d360-analyze. It gives a Data Cloud 360° view of one Agentforce session. A request to trace, inspect, summarize or describe a specific session, identified by something like an Agent Session UUID, is what it is designed to respond to.

**You want to understand agents running in production.** Pick agentforce-observe, which analyzes production behavior by means of session traces and Data Cloud. It is the skill to expect when you query STDM session data or Data Cloud trace records. Managing Agent Health Monitoring (AHM) alerts is also part of its job.

**You need to define how an agent sounds and behaves.** This calls for agentforce-persona-generate. Over four phases that run in sequence, it designs an AI agent persona made up of identity, voice, tone, behavioral style and guardrails. The persona is then encoded into Agent Script, meaning .agent files, or into field values in Agentforce Builder.

**You are starting from Einstein Bots.** Use agentforce-bot-upgrade, which turns those bots into Agentforce agents end-to-end and in one pass. The steps that it orchestrates include producing an Agent Spec per bot, reconciling planners across bots, and authoring through the agentforce-generate skill.